**Dumping a finished batch to the terminal**

*Just want to eyeball what came back from my Claude API Message Batch before building anything fancier. How do I loop over the output in Ruby and print one line for each request?*

Iterate `results_streaming` with `each`. Every `entry` carries the outcome in `entry.result` and the label you gave the request in `entry.custom_id`:

```ruby
client.messages.batches.results_streaming(batch.id).each do |entry|
  result = entry.result
  puts "[#{entry.custom_id}] #{result.type}"
end
```

Put the `custom_id` on every line. Results arrive in any order, so an unlabeled third line doesn't necessarily belong to your third request. The printed `result.type` will be `succeeded`, `errored`, `canceled` or `expired`, held as Symbols in the Claude Ruby SDK. Note the method name as well, since Ruby has no `batches.results`.